Before a migration, the owner of a pottery glaze calculator searches the Java code and finds three services that each set a token allowance for Claude's reasoning. She needs to know which can stay as they are.

The allowance is a fixed thinking budget, written in the Claude API Java SDK as `ThinkingConfigEnabled.builder().budgetTokens(N)`. Its status falls into three groups:

| Models | Fixed budget |
|---|---|
| Older than 4.6 | The way to enable thinking (N at least 1024 and below `maxTokens`) |
| Opus 4.6, Sonnet 4.6 | Deprecated |
| Fable / Mythos 5/5.1/5.2, Opus 4.7+, Sonnet 5+ | Removed; the request gets a 400 |

A service on a pre-4.6 model keeps its budget. One on Opus 4.6 or Sonnet 4.6 should move to adaptive thinking, where Claude chooses when and how much to think. One headed for the last group has to drop the budget, replacing it with `.thinking(ThinkingConfigAdaptive.builder().build())`.